**`isinstance()` checks in the Python Claude Agent SDK**

`isinstance()` is how Python code identifies message types in the Claude Agent SDK, using classes imported from `claude_agent_sdk`. For an `AssistantMessage`, loop over `message.content`. A `TextBlock` exposes `block.text`, and a `ToolUseBlock` exposes the tool's name as `block.name`.

```python
from claude_agent_sdk import query, AssistantMessage, ResultMessage, TextBlock, ToolUseBlock

async def main():
    async for message in query(prompt="Summarize this project"):
        if isinstance(message, AssistantMessage):
            for block in message.content:
                if isinstance(block, TextBlock):
                    print(f"Claude: {block.text}")
                elif isinstance(block, ToolUseBlock):
                    print(f"Tool call: {block.name}")
        if isinstance(message, ResultMessage):
            print(message.subtype)
```